A deferred tool, meaning a Claude API `tools` entry with `defer_loading: true`, sits outside the compared prefix until something references it. The compared prefix is the system prompt, tool set and earlier messages that the API matches against a `thinking` block's `signature` on preserved-thinking models (Claude Fable 5.2, Claude Mythos 5.2, Claude Fable 5.1, Claude Mythos 5.1, Opus 5.5+, Sonnet 5.5+, Claude Haiku 5.5). Appending an unreferenced deferred tool mid-conversation is therefore safe, and it is how late tools are added. A regular tool gets no such exemption and must never be appended once the conversation is under way.